**Q: New to Claude Code on a Windows laptop. `/ship` reviewed my change, but Claude never followed up on the pull request. Is something broken?**

Possibly not. That follow-up is called a watch: Claude's continuing work on the pull request, which normally begins after `/ship`'s review or when you type `/steward`. There are situations where `/ship` can still do its review but a watch can't begin. On native Windows, that happens if Git for Windows isn't installed, or if your Claude Code version is earlier than v2.1.339, so check both. Separately, on GitHub, a watch can't start on a pull request that another person opened.